High-resolution studio shots are the pride of a regional auction house, and its developer wants Claude to draft lot descriptions from them. The backend calls the Messages API on Amazon Bedrock. The first design passes the web address of each photo and bundles a dozen full-size views of a lot into one request.

That design needs changes. Vision, Claude's image input, works with all models in the Messages API on Amazon Bedrock, under three conditions. Images must use the `base64` source type, with the encoded data embedded in the request body; `url` and `file_id` sources are not available. Each image is limited to 5 MB, measured in base64-encoded form. The total request size limit is also lower on this platform. The developer therefore fetches each photo, resizes it until the encoded version fits within 5 MB, and sends fewer views in each request.